Four changes distinguished the December 10, 2026 release of Anthropic's proactive work agent, by the company's account: more of the work gets finished, interruptions are less frequent, integration with other Claude products goes deeper, and more of the agent's activity is visible. Anthropic traced them to a research preview whose first participants were startups, founders, and small businesses, with more users and countries added afterward. The product that went through this preview is Claude Duet.